**Background MCP tool results over 50,000 characters in Claude Code**

To use less context, Claude Code writes very long results from background MCP tools to a file. This behavior dates from version 2.1.346, released on December 11, 2026, and it applies once a result goes past 50,000 characters. The limit is not fixed for every tool: the tool itself can raise it through `anthropic/maxResultSizeChars`.